Alice, known as `usr_abc123` in a recruiting platform's database, wants the platform's agent to work with her Slack account. The developer needs somewhere to keep her login that can be traced back to her user record.

A vault in Claude Managed Agents fits, modeled around this one end user. A vault holds credentials for MCP servers. In the Ruby SDK, `client.beta.vaults.create` takes a `display_name` and a `metadata` hash, and here the metadata carries the platform's own user ID:

```ruby
vault = client.beta.vaults.create(
  display_name: "Alice",
  metadata: {external_user_id: "usr_abc123"}
)
puts vault.id # "vlt_01ABC..."
```

The returned vault has an ID like `"vlt_01ABC..."`. Alice's Slack OAuth credential is stored in it next, through `client.beta.vaults.credentials.create(vault.id, ...)` with an `auth` hash of type `"mcp_oauth"`. A session for Alice then attaches the vault with `vault_ids: [vault.id]`.